**Q: Two hobby apps of mine share one Claude Console organization, and I'd like to understand what pushes the API bill up or down. Where should I look, and what matters most?**

Open the Cost page in the Claude Console, at `platform.claude.com/spending/cost`. That page is where you track what you spend on the Claude API.

Two things drive most of the monthly total: the model each app calls and how often the app runs. When the number climbs, check those first. Has one app moved to a different model, or started running more frequently? Compare your model choices against Claude API pricing as you read the Cost page. If the organization is linked to a Claude Max, Ultra, or Team plan, the same two factors mainly decide how fast its included monthly API credits are used.